"I can't run the ordinary-observer test without seeing the patent figures and the accused product." That is how Claude is told to open a request for materials when a design patent is asserted. The request covers every figure of the patent drawings along with broken-line disclaimers, accused-product photos from comparable angles, and whatever prior art designs the user knows about. The instruction comes from the infringement-triage skill in Anthropic's ip-legal plugin (repository claude-for-legal). Since Claude lacks a direct view of drawings and product, the skill limits this output largely to gathering materials and framing the analysis.